Given only the name `example-resource`, the Anthropic SDK's client for Claude in Microsoft Foundry builds the address `https://example-resource.services.ai.azure.com/anthropic/` by itself, following the template `https://{resource}.services.ai.azure.com/anthropic/`. You may instead supply the whole URL. Pick exactly one approach, since they are mutually exclusive: the name goes in `resource`, and the complete URL goes in `base_url`.